**The `limit` parameter of List Federation Issuers**

`limit` is an optional numeric query parameter of `GET /v1/organizations/federation_issuers`, the Claude API's beta List Federation Issuers endpoint. It sets the number of results per page. The default is 20, the minimum is 1 and the maximum is 100. This request asks for the largest allowed page:

```
GET /v1/organizations/federation_issuers?limit=100
```

Results beyond one page are reached with the `page` cursor parameter.